The lead-finder skill in Anthropic's Small Business plugin tells Claude, through its output template, to write prospects to the CRM only after an explicit yes and only after saying exactly what will happen. The template's example uses HubSpot:

```
Ready to add to HubSpot: 47 companies and 39 contacts, tagged
"prospect-list-2026-07". Nothing existing gets modified. Say go and I'll create them.
```

The message gives the counts, names the tag and confirms existing records are untouched. The stated reason is that a bad bulk import takes hours to unwind, and the owner has no way to preview it themselves.